A solo wealth advisor in a two-person office has heard that Anthropic publishes ready-made workflows for meeting prep and follow-up, and she wants to get them onto her machine. What she needs is Claude for Financial Advisors, a plugin of workflows for Claude Cowork that draw live data from her firm's tools through third-party connectors. Installing it takes two commands, run in this order:

```
claude plugin marketplace add anthropics/claude-for-financial-advisors
claude plugin install claude-for-financial-advisors
```

The first command adds the `anthropics/claude-for-financial-advisors` repository as a plugin marketplace. The second installs the plugin itself, named `claude-for-financial-advisors`. Once it is in place, the `/onboarding` skill offers a guided first-run setup that learns her firm, priorities and tech stack, connects her tools and runs a sample demo.